Dmitri wrote his own loop for an agent that books meeting rooms in a desktop calendar. When an action fails, he breaks out of the loop and sends back only the results collected so far, leaving the remaining requests unanswered.

Stopping is right, but dropping the rest is not. In a manual loop for the beta computer toolset (`computer_toolset_20260801`) in the Anthropic Python SDK, a skipped computer `tool_use` still needs a result. For each one, he appends an error `BetaToolResultBlockParam` in place of calling `desktop.tool_result(use)`, which would run the action. Here `uses` holds the turn's computer `tool_use` blocks and `desktop` is his driver.

```py
from anthropic.types.beta import BetaToolResultBlockParam

results: list[BetaToolResultBlockParam] = []
for use in uses:
    if results and results[-1].get("is_error"):
        results.append({
            "type": "tool_result", "tool_use_id": use.id, "toolset_name": use.toolset_name, "is_error": True,
            "content": "Not executed: an earlier computer action in this turn failed.",
        })
    else:
        results.append(desktop.tool_result(use))
```